**Q: I assumed a repository's monthly spend limit was a hard ceiling for PR Steward. We went over it and it kept responding to pushes. Bug?**

That is expected behavior. When a repository reaches its monthly spend limit, which you set in its **Edit** dialog on the **Claude Ship** page, PR Steward pauses on each pull request only after a quiet period on that pull request. Until the quiet period arrives, it keeps working, and that includes new pushes and comments.

A self-hosted environment changes the outcome. There, PR Steward stops instead of pausing, and a person with write access has to start it again.

Neither case gives you a hard ceiling: spend can pass the limit before PR Steward pauses or stops.